S&P - Deterministic Retrieval, the Kensho-built Claude marketplace plugin for S&P Global data, has three tools for mergers and transactions. They are `get_mergers_from_identifiers`, `get_merger_info_from_transaction_id` and `get_advisors_for_company_in_transactions`. Only the first of the three carries the `_from_identifiers` ending that most of the plugin's 22 tool names share.